**claude-code-action report: how is a single tool call rendered?**

Going by the test fixture `test/fixtures/sample-turns-expected-output.md` in anthropics/claude-code-action, each tool call gets a `### 🔧` heading with the tool's name in backticks, for example `Read`, `Edit` or `mcp__github__add_pull_request_review_comment`. Its parameters follow as a JSON code block. The fixture shows a multi-line result in a code block under `**Result:**`, while one-line results appear inline after `**→**`, as in `**→** Successfully posted review comment to PR #123`. Every turn closes with an italic line of the form "Token usage: N input, N output". The `Read` call from the fixture, with its made-up sample values:

````markdown
### 🔧 `Read`

**Parameters:**
```json
{
  "file_path": "/path/to/sample/file.py"
}
```

**Result:**
```python
def example_function():
    print("Debug message")  # This should be removed
    return "Hello World"

if __name__ == "__main__":
    result = example_function()
    print(result)
```

*Token usage: 150 input, 75 output*
````